To let a pending server tool call finish on the Claude API, answer only the calls that your own code executes. Put nothing except their `tool_result` blocks in the user message, and resend an unchanged `tools` array. For a server tool that Claude invoked directly, that follow-up request is when the API runs it, so the following response begins with its result block. This applies when a response holds client `tool_use` blocks plus an unresolved `server_tool_use` block.